**Why doesn't my memory list include the text?**

*I assumed listing a Claude Managed Agents memory store would hand back every file's contents, but all I see is metadata. Do I need to fetch each memory one by one?*

You don't. Listing a memory store (public beta) uses `view="basic"` unless you say otherwise, and that view returns metadata only. Ask for `view="full"` and each memory in the result includes its `content`. With the Python SDK:

```python
for m in client.beta.memory_stores.memories.list(store.id, view="full"):
    if m.type == "memory":
        print(m.path, m.content)
```

The `type` check skips directory-like `memory_prefix` entries, which hold only a path. Leave `view` at its default when metadata is all you need.